**Keeping a danger check on a run nobody is watching**

Someone who leaves Claude Code working alone on a task at work still wants risky actions to be screened. That screening comes from a classifier that looks at most actions and flags the dangerous ones, and it does nothing to confirm that the resulting code works. To keep this safety net in place, leave the unattended run in auto mode instead of choosing bypass permissions, and plan a separate check for correctness afterward.